# Case study: a platform team checks its monitoring after Claude Code 2.1.347

A platform team runs Claude Code on Bedrock through a proxy, exports OpenTelemetry traces, and operates self-hosted runners. After moving to version 2.1.347 (December 14, 2026), the team worked through four items.

A dashboard that filtered `claude_code.llm_request` spans by model needed editing, because the release dropped the `[1m]` tag from `gen_ai.request.model`. A query on `gen_ai.response.id` needed care too: the attribute became the message ID and is absent on failed requests. The exporter itself gained retries over HTTP when the collector can't be reached, along with IPv6 addresses and `user:password@` in endpoints.

Next, the proxy refused some requests. Bedrock, Google Cloud and Claude apps gateway requests had started to carry an extra beta header. The team let the header through. Its other option was `CLAUDE_CODE_DISABLE_EXPERIMENTAL_BETAS=1`, which drops all the beta headers and not just the new one.

The team also told developers about an improvement on those same three platforms. With newer models, using `/effort` to change effort keeps the prompt cache, and a turn with `ultrathink` runs at xhigh.

Finally, one runner stopped polling. An engineer called `GET /healthz` and read the new `connected` and `last_error` fields, which show the reason. The team added alerts on the two new `/metrics` gauges for low memory on Linux, which come with a log warning. It also removed the restart from its secret rotation steps, since the orchestrator picks up a new secret from `--environment-secret-file`.